While comparing records, an accounts assistant at a furniture workshop notices that the invoice numbers in Airwallex look nothing like the ones in the company's books. She needs to know which Airwallex invoice corresponds to which ledger entry.

The mismatch is expected. Airwallex assigns its own `number`, in the form `INV-XXXX-0002`, and it matches nothing in the ledger. The invoice-chase skill in Anthropic's Small Business plugin therefore pairs the records by other means. When the Airwallex invoice was created with the ledger invoice number in its `metadata`, the skill matches on that. Otherwise it matches by customer plus amount plus due date. To identify the customer, it calls `retrieve_billing_customer` on the invoice's `billing_customer_id`, which gives the name and email.